The owner of a small record label knows which studio bill was paid in crypto but remembers only that it happened "sometime after we got it." She has no hash at hand.

Starting from an invoice or bill, the `tres-invoice-bill-matching` skill in the TRES Finance plugin for Claude Code falls back to searching the TRES ledger always for bills, and for invoices that have zero suggestions. Its first instruction is that Claude ask for an approximate date of payment and remind the user: "if you have the tx hash, that's fastest".

If she can't be specific, Claude defaults to a window that opens on the bill's creation date:

```
[dateCreated, dateCreated + 60 days]
```

The window looks only forward because the skill holds that payments happen on or after the bill or invoice date, usually within days, and not before.